A retired bus driver has joined a community garden committee, and the others keep talking about composting as though everyone already understands it. He has no background in the subject, and long articles lose him by the second paragraph. He wants something mostly visual that assumes no knowledge at all.

The eli5 plugin, in the GitHub repository anthropics/claude-plugins-community, is made for a reader in his position. Its one-line description is "Explain any topic like I'm 5." For a given topic, it produces an HTML artifact with big pictures and very few words, aimed at someone who knows nothing about that topic.

The repository, a read-only mirror of community-contributed plugins for Claude Cowork and Claude Code, is deprecated and will be archived and then deleted. Its README says to find plugins at claude.ai/plugins instead, and warns that plugins installed from this marketplace may stop loading.